**Finding out who archived or changed a Claude API federation rule**

Token exchange through a Claude API federation rule is refused once the rule has been archived. To see who was responsible, look for a tagged actor ID with the prefix `user_` or `svac_` in `archived_by_actor_id`. The creator appears the same way in `created_by_actor_id`, and the actor behind the last update in `updated_by_actor_id`. Whether the rule is archived at all shows in `archived_at`, which is non-null for an archived rule.